**Troubleshooting: a streamed Claude tool call looks empty or malformed**

These entries are for developers who handle Messages API stream events directly. A `tool_use` block is the content block in which Claude calls a tool.

*Symptom: `input` is `{}`.* Your handler is probably reading arguments from `content_block_start`. For a `tool_use` block, that event gives you the call's `id`, such as `toolu_01T1x1fJ34qAmk2tNTrN7Up6`, and the tool's `name`, such as `get_weather`. The input there is empty and is filled in by later deltas.

*Symptom: the JSON parser fails on a delta.* Each `input_json_delta` carries only a piece of the JSON in `partial_json`. One weather call produced these six pieces:

```text
""
"{\"location\":"
" \"San"
" Francisc"
"o,"
" CA\"}"
```

The first is an empty string, and the city name is cut across two events. Append the pieces to a buffer and parse when `content_block_stop` arrives, which here gives `{"location": "San Francisco, CA"}`.

*Symptom: `stop_reason` is `null`.* That is its value in `message_start`, the first event. Take the stop reason from `message_delta`, which reports `"stop_reason": "tool_use"` plus `usage.output_tokens` when the response ends in a tool call. The `message_stop` event follows it.

*Symptom: gaps between events while arguments are generated.* By default the API buffers each key and value of `input` until it is complete, so delays can occur. Fine-grained streaming is available for tool parameter values. It is a per-tool setting, enabled with `eager_input_streaming` on the individual tools that should use it.